Since the retirement of August 5, 2026, one Opus model ID from 2025 no longer works on the Claude API, and `claude-opus-4-8` is the recommended substitute. The ID in question is `claude-opus-4-1-20250805`, which identifies Claude Opus 4.1. Developers using it had been told on June 5, 2026, the day it was deprecated.